The owner of a design agency's Claude Team plan opened a support conversation about a designer whose account was misbehaving, and she has been copying each message into a group chat so her IT admin can follow along. There is a cleaner way. A conversation begun in Anthropic's support messenger includes only the person who started it. Replies also arrive by email, though, and the email thread is the same conversation. To add a colleague, such as the affected designer or the IT admin, she replies from the email thread and puts them in cc. From then on, anything they send back joins that same support conversation.